**A locked-down network and a file that still gets quoted**

With networking limited and every other security setting applied, an agent can still copy the contents of a readable file into its answer or its tool output. Claude Managed Agents (beta) settings reduce risk and do not eliminate it. The resulting rule concerns what you load in the first place: if some data must never get out, keep it out of the Managed Agents sandbox.